Before launch, the technical lead at a small travel agency asks a plain question: if the new flight-lookup server needs no login, what could an unknown caller actually cost the company?

The abuse-protection reference in the `build-mcp-app` skill, part of Anthropic's `mcp-server-dev` plugin, starts from the fact that an authless StreamableHTTP MCP server is reachable by anything on the internet. Authless means that callers present no token. The reference names three resources to protect:

1. The server's own compute.
2. Any upstream API quota that its tools consume.
3. Egress bandwidth for large `callServerTool` payloads.

For the agency, the second item is the quota on whatever flight-data API the tools call, and the third matters if tool results are large. The lead can check that each of the three has a defense before the server goes live.